Anthropic is ISO/IEC 42001:2023 certified for responsible AI management and is SOC 2 Type II audited, according to the CIO FAQ in its Claude for legal adoption roadmap. Additional documentation is available at trust.anthropic.com. The same site carries a current list of Anthropic's subprocessors, and Anthropic updates that list as it changes.